`anthropic.BetaManagedAgentsMCPOAuthRefreshUpdateParams` supplies a new refresh token when an MCP OAuth credential in a Claude Managed Agents vault is rotated through the Go SDK. A vault is the store for MCP server credentials. The struct is the `Refresh` value inside `anthropic.BetaManagedAgentsMCPOAuthUpdateParams`, next to `AccessToken` and `ExpiresAt`:

```go
update := &anthropic.BetaManagedAgentsMCPOAuthUpdateParams{
    AccessToken: anthropic.String("xoxp-new-..."),
    ExpiresAt:   anthropic.Time(time.Date(2026, time.May, 15, 0, 0, 0, 0, time.UTC)),
    Refresh: anthropic.BetaManagedAgentsMCPOAuthRefreshUpdateParams{
        RefreshToken: anthropic.String("xoxe-1-new-..."),
    },
}
```

Both tokens are wrapped in `anthropic.String` here, while the create params take them as plain strings.